**`thinking.display` set to `updates` (Claude API beta)**

`thinking.display` is a Claude API setting that, in a beta Anthropic announced on September 1, 2026, can be set to `updates`. With that value, the developer gets the short progress notes Claude writes between tool calls. The stated purpose is that an application's users have something to read while an agent works. Anthropic's changelog refers to the feature as progress notes from thinking.

```
thinking.display: updates
```